**How to fetch one RBAC Group's Claude Code managed settings with curl**

The Claude API has an endpoint, Get RBAC Group Claude Code Managed Settings, that returns the Claude Code managed settings of a single RBAC Group. It belongs to the Claude Code Managed Settings API, a beta that only Claude Enterprise organizations can use.

1. Get the right credential. The endpoint accepts an organization-level Admin API key that carries the `read:claude_code_managed_settings` scope. The command below reads that key from `ANTHROPIC_API_KEY`.

2. Identify the group. The only path parameter is `rbac_group_id`, a string that begins with `rbac_group_`. Store it in a shell variable:

```bash
RBAC_GROUP_ID=rbac_group_012rppKaSVsmTo6NqRDXQXNF
```

3. Choose the headers. `anthropic-version` is an optional string on this endpoint. `anthropic-beta` is not optional, and it has to carry `ce-claude-code-managed-settings-2026-10-06`.

4. Send a `GET` request to `/v1/organizations/claude_code/managed_settings/rbac_groups/{rbac_group_id}`:

```bash
curl https://api.anthropic.com/v1/organizations/claude_code/managed_settings/rbac_groups/$RBAC_GROUP_ID \
    -H 'anthropic-version: 2026-10-21' \
    -H 'anthropic-beta: ce-claude-code-managed-settings-2026-10-06' \
    -H "Authorization: Bearer $ANTHROPIC_API_KEY"
```

The Admin API key travels as a bearer token in the `Authorization` header. That header is in double quotes so the shell expands the variable, while the two fixed headers use single quotes. To read a different group, change the value of `RBAC_GROUP_ID` and run the command again, since each call retrieves the settings of one group.